**Connection** and **Certificates** are the two sections you see after opening an MCP tunnel in the Claude Console. MCP tunnels, a research preview on Claude Platform, route traffic to MCP servers running in a private network. **Connection** lists the tunnel's **Domain** and **Token**, while **Certificates** holds the CA certificates registered on it. The domain is assigned automatically and looks like `abcd1234.tunnel.anthropic.com`. Each route that your proxy defines is a subdomain of that value, such as `wiki.abcd1234.tunnel.anthropic.com`.